**I figured unknown settings would be ignored, but the new self-hosted Claude Managed Agents release logs `'server' has invalid keys:` and names one of mine. What should I set it to?**

Nothing: remove it. The message has the form `'server' has invalid keys: {setting}`, and it means that the release you're starting has no setting by that name, so no value would be the right one.

Delete the setting that appears in the message, then run the same command that produced the error. If you deploy on Kubernetes, look in the server values file, where settings sit under `server.config`.